A question for Claude is not placed in a Go request as a bare string. The text is first wrapped in a text block, the block becomes a user message, and the message joins a slice of `anthropic.MessageParam`. In the Claude API Go SDK, `anthropic.NewTextBlock` and `anthropic.NewUserMessage` handle the first two steps. The struct that collects the slice along with the model id and `MaxTokens` is `anthropic.MessageNewParams`.

```go
question := anthropic.NewUserMessage(anthropic.NewTextBlock("What is the capital of France?"))
params := anthropic.MessageNewParams{
    Model:     "claude-opus-5-6",
    MaxTokens: 16000,
    Messages:  []anthropic.MessageParam{question},
}
```